**Does a Compliance Access Key have any reach into the Admin API?**

*I thought these claude.ai keys were confined to Compliance API endpoints. A colleague says the org data scope goes further.*

Your colleague is right. A Compliance Access Key with `read:compliance_org_data` can also make certain reads through the Admin API. It reads your organization's plugins and plugin marketplaces, which includes members' personal plugins and their files. It also reads your organization's connectors and members' connector requests, and those reads are in beta.

These responses identify members. They carry user IDs, and some of them carry names and email addresses, so take that into account when you grant the scope.